The staff page in a courier company's admin console has a search box and, on each row, three buttons: view, change access level, and remove. The developer connecting it to the company's Claude Enterprise (claude.ai) organization expects three different URLs per person.

The Admin API uses one path for all three buttons, and the HTTP method selects the action:

```
GET    /v1/organizations/users/{user_id}   read the member
POST   /v1/organizations/users/{user_id}   change the member's role
DELETE /v1/organizations/users/{user_id}   remove the member
```

The search box and the full table both use `GET /v1/organizations/users`, which lists members or finds one by email address. The reads need an Enterprise Admin API key with `read:members`; the other two need `write:members`.

Some rows should have those two buttons disabled. Members holding `owner`, `membership_admin` or `primary_owner` cannot be modified or removed through this API, and role updates can assign only `user` or `managed`.